Citi chose Claude as part of its AI-powered Developer Platform, according to a customer quote on Anthropic's Claude Code for Enterprise page. The quote gives three reasons for the choice: Claude's advanced planning and agentic coding capabilities, its focus on safety and reliability, and its compatibility with Citi's workloads.